The Microsoft 365 connector for Claude Desktop, configured in Claude for Government, lets Claude work with a member's Outlook, OneDrive, SharePoint and Teams content. It calls Microsoft directly from each member's device. Every device therefore needs outbound HTTPS access to two hosts for the agency's Azure cloud: the Microsoft Entra sign-in host and the Microsoft Graph host. The connector's Microsoft 365 calls need no outbound access to any Anthropic host. OneDrive and SharePoint file downloads also need the tenant's SharePoint and OneDrive hosts.